Your client may decide not to sample a particular request to the Claude API, and an MCP (Model Context Protocol) server downstream can learn of that decision. The API forwards a W3C `traceparent` to the server in `params._meta` even then, without changing the client's choice. This holds for both the Messages API's and the Managed Agents MCP connectors. What carries the choice is the sampled flag: it stays off, which lets the server tell whether to record OpenTelemetry spans.